**Link and authorize** is the button on the last screen of the Linked billing approval page, where the customer has reviewed what the app can do, including its spend cap. Clicking it sends the browser back to the developer's app. The approval page shows no confirmation screen in between. Linked billing is a beta feature of the Claude API.